Teams that want help writing eval cases for a shopping or merchant agent can use a Claude Code plugin whose eval-authoring skill follows the approach recommended in Anthropic's September 2026 "A guide to the anatomy of effective commerce agents." The plugin ships alongside a consumer agent, a merchant agent, and examples that can be run for retail, travel, telecom, and entertainment. All of it is in the reference repository anthropics/commerce-agents.